A stored Claude Code settings document can be in a state where it is currently neither readable nor replaceable. An organization facing this has two routes: ask support for help, or, when the settings are no longer needed, get rid of them by deleting the group's settings or clearing the default. The beta Claude Code Managed Settings API reports the condition with HTTP status 400 and the error code `cmek_feature_unsupported`.